A front-end developer, Jonas, is rendering a suggestion list from a Model Context Protocol (MCP) server. He would like to show a hint such as "3 of 10 matches" and needs to know what the reply contains.

The result of a `completion/complete` request, called CompleteResult, has a `completion` object with three fields. `values` is the array of suggestions. `total` is an optional count of all matches. `hasMore` is an optional boolean that shows whether additional results exist. A response looks like this:

```json
{
  "jsonrpc": "2.0",
  "id": 1,
  "result": {
    "resultType": "complete",
    "completion": {
      "values": ["python", "pytorch", "pyside"],
      "total": 10,
      "hasMore": true
    }
  }
}
```

Here three of ten matches came back. Since `total` and `hasMore` are optional, Jonas's hint must also cope with replies that leave them out.